**TLS certificate checks in Claude Code 2.1.347**

TLS in Claude Code became stricter in version 2.1.347, in a change marked as breaking. It refuses trusted root and intermediate certificates of two kinds: those that aren't marked as a certificate authority, and those that are limited to another use. Anthropic's instruction for affected certificates is to reissue them and remove the old copies.